**Platform count versus CRM count: a comparison**

An ad platform and a CRM (customer relationship management system) give different totals for the same campaign. The ad-manager skill in Anthropic's Small Business plugin says the two will never match, and that "the gap is information, not an error." It lists separate causes for each side.

| Why platforms report more | Why the CRM reports fewer |
|---|---|
| View-through conversions: someone saw the ad, did not click, and bought later | Records created by hand have a blank source field |
| Cross-device attribution that the CRM cannot see | Phone calls and walk-ins carry no digital source at all |
| Attribution windows, often 7 days after a click and 1 day after a view | Some form fills never became a CRM record |
| Several platforms each claim one conversion when a customer touched several ads | |

Attribution here means crediting a conversion to an ad, and the window is the period during which that credit is given.

The skill has Claude reconcile the two in four steps. First it pulls platform-reported results per campaign. Next it pulls CRM leads and closed deals with that source over the same dates. The two sets then appear side by side, each labeled by who reported it. Finally, the owner gets a single number to steer by, which is cost per closed job from the CRM, while the platform figure is labeled as the optimistic bound.